**What does `--admin` do in `ant auth login`? Does it swap out my normal permissions?**

It adds to them. `--admin` adds the `org:admin` scope to the scopes that a sign-in to Anthropic's `ant` CLI already requests. You need the admin role and the latest version of `ant`. The commands change environment variables, so run them in a shell that you keep for administration:

```bash
ant profile list
unset ANTHROPIC_API_KEY
ant auth login --profile admin --admin
export ANTHROPIC_AUTH_TOKEN=$(ant auth print-credentials \
  --profile admin --access-token)
```

Note which profile the list marks with an asterisk. The sign-in makes `admin` the active profile, for your other shells too, and you'll want to switch back later. Organization webhooks are an exception: they require a different way of signing in.